An accountant's assistant app lets Claude operate a spreadsheet program on a virtual desktop. Tomás, who maintains the app, has been cropping and enlarging screen captures in his own code because the figures in the cells are tiny. He would rather offer Claude a way to look closer on its own.

His app uses the `computer_20251124` version of the computer use tool in Claude's beta Messages API, and that version has a field for this purpose. `enable_zoom` is an optional boolean that decides whether an action for taking a zoomed-in screenshot of the screen is enabled. Tomás sets it to `true` in the JSON tool definition:

```json
{
  "type": "computer_20251124",
  "name": "computer",
  "display_width_px": 1920,
  "display_height_px": 1080,
  "enable_zoom": true
}
```

The field belongs to this single tool. The separate computer toolset, `computer_toolset_20260801`, has no `enable_zoom` field.